**What was the Code Mode announcement for Claude Code?**

Anthropic announced Code Mode for Claude Code on November 12, 2026, and labeled it a beta. It is an experimental feature that you have to opt into. With it enabled, Claude writes JavaScript that calls your tools, MCP tools among them, and then reads back only the portion of the results that it needs. Anthropic's changelog entry carried the title "Code Mode trims tool output in Claude Code", which describes the effect: Claude reads what its code returns instead of every tool result in full.